**Q: What happens if I type "Send them out" to the Claude for Manufacturing supplier quote skill?**

You should get the drafts back along with one sentence saying that nothing was sent. The plugin's `approval-gates.md` file instructs the `supplier-quote-request` skill to call no send tool, and M365 is read-only, so the sending is yours to do as the buyer. The skill is told not to report any email as sent until you say you sent it. At that point it records the send using the date you give and your own words.